A pet-adoption matching service has one tool-calling bot on Claude Opus 5.5 and another on Claude Opus 5.6. Its sole engineer fears that adopting Claude Fable 5.2 means two rewrites of the tool loop.

Much of the request code carries over. Claude Fable 5.2 uses the same Messages API and tool use patterns as Claude Opus 5.5. Both always think adaptively, meaning the model determines when and how much to think, and both answer forced tool choice with a 400 error. In Python, the model line changes like this:

```python
model = "claude-opus-5-5"  # Before
model = "claude-fable-5-2"  # After
```

Differences such as data retention, pricing and default effort still need review. For the second bot, most Claude Opus 5.5 steps apply with `claude-opus-5-6` as the replaced ID, because it has the same prices, rate limits and default effort. Model switches, fallback models, structured outputs and prefix checks differ and are planned first.